Museum staff use a C# kiosk app that answers visitor questions with Claude. Its setup code fills in a settings object with a default key and later overwrites it with a different kind of secret for the evening tours. Since the move to the `Anthropic` package v13, that second assignment throws.

In the C# SDK v13, which uses API version `2026-10-21`, a client's credential is one of `ApiKey`, `AuthToken` or `ClientOptions.Credentials`. Setting a second one throws an `ArgumentException`:

```csharp
// Throws an ArgumentException in v13
AnthropicClient broken = new() { ApiKey = apiKey, AuthToken = token };

// Works
AnthropicClient client = new() { AuthToken = token };
```

A `null` value doesn't count as a credential. To swap credentials in a `ClientOptions` that the app built itself, set the old property to `null` first, such as `ApiKey`, and then assign the new one, such as `AuthToken`.